The status of outcomes in Claude Managed Agents is beta, and the beta header is `managed-agents-2026-04-01`. An outcome tells a session what the end result should look like and how to measure its quality. The feature is supported on three platforms and is in beta on each one: the Claude API, Claude Platform on AWS, and Claude Models on Google Cloud (Anthropic managed).